**When the cache shortens on usage credits**

A Claude subscriber may find that cached prompts in Claude Code last an hour at first and later only 5 minutes. The change follows billing. Inside the plan's included usage, your own turns and some accompanying helper requests receive the 1-hour TTL with no environment variable set, and the move to usage credits brings those turns down to 5 minutes. To hold the main conversation at one hour even on usage credits, give the value `1h` to the `promptCacheTtl` setting.